**`target` and `focus` in Claude Code plugin eval graders**

`target` (on `regex` graders) and `focus` (on `llm` graders) choose what a grader looks at in `claude plugin eval` (Claude Code v2.1.269 or later). They accept the same five values: `last_message`, `trace`, `files`, `{ source: file, path: <path> }`, and `mock_calls`. The default, `last_message`, is Claude's final response text. `mock_calls` is each call Claude made to a mocked MCP tool, with its input and the mock's answer.

```yaml
---
type: regex
pattern: create_issue
target: mock_calls
---
```